November 16, 2026 at 11:59 pm PT is the deadline for a Claude Pro subscriber or a standard Team seat holder to restore spent Fable usage once for free. Qualifying depends on an earlier cutoff: paid billing had to exist before November 9, 2026 at 10:00 am PT. Team seats are judged by the organization's billing, and the member also needs to have joined before that time. What these subscribers receive is a single Fable limit reset, granted alongside the week of included Fable models in the Claude Fable 5.2 launch offer.